A developer debugging test failures in the re:Invent 2025 long-horizon coding agent demo might wonder why the agent can't "just fix" the JSON with a shell command. The design requires the agent to make those changes with the Edit tool and screenshot verification. To enforce that, the security layer in the archived anthropics/riv2025-long-horizon-coding-agent-demo repository deliberately blocks bash commands that use `jq`, `sed`, `awk`, `python3`, redirection and the like on `tests.json`.